A platform lead, Ibrahim, hears two requests from his developers. Some want Claude to apply every change unprompted starting tomorrow, and others want to confirm each edit forever. He needs a rule for when hands-off work is reasonable.

Claude Code auto mode is the mode where the engineer approves the plan and Claude then applies each change without a per-edit prompt. According to Claude Academy's AI-native SDLC playbook, it becomes the default for routine work as guardrails mature. The guardrails are a tuned `CLAUDE.md`, skills that encode policy, hooks that block unsafe actions, and a test suite Claude can run. Routine work means a tight `spec.md` (the specification), a small blast radius, and code the tests already cover. Ibrahim builds up those four guardrails, then makes auto mode the default for changes that match that description.